# What the `AskUserQuestion` tool returns in the TypeScript Agent SDK

`AskUserQuestion` is the built-in Claude Code tool that puts structured questions to the user. In the TypeScript Agent SDK, its result has the type `AskUserQuestionOutput`, exported from `@anthropic-ai/claude-agent-sdk/sdk-tools`. The result records both what was asked and how the user responded.

The `questions` array repeats what was asked. Each entry has the `question` text, a `header`, a `multiSelect` boolean and a list of `options`. An option has a `label`, a `description` and, optionally, a `preview`. The user's choices arrive in `answers`, typed as `Record<string, string>`. Three more fields are optional: `response`, `annotations` and `afkTimeoutMs`.

Some users type a freeform reply instead of picking from the structured questions. That text is placed in `response`, and its presence changes what Claude sees. Claude receives "The user responded: …" in place of the per-question answer list.

The `annotations` record holds extra detail. Each entry can carry `preview`, `notes` and `unanswered`. An app that sets `unanswered` picks the value that matches what the user did:

| User action | Value |
| - | - |
| Skipped the question | `skipped` |
| Sent a chat message instead | `replied_in_chat` |
| Closed the question | `dismissed` |

The complete type:

```typescript
type AskUserQuestionOutput = {
  questions: Array<{
    question: string;
    header: string;
    options: Array<{ label: string; description: string; preview?: string }>;
    multiSelect: boolean;
  }>;
  answers: Record<string, string>;
  response?: string;
  annotations?: Record<string, { preview?: string; notes?: string; unanswered?: "skipped" | "replied_in_chat" | "dismissed" }>;
  afkTimeoutMs?: number;
};
```